The state of Claude Tag read-only mode, which limits manual changes in claude.ai and Slack, cannot be reached through the Claude Tag API (beta, Claude Enterprise organizations only). No endpoint reads the mode, and none changes it. Checking it, turning it on, and turning it off are all done by an organization owner in claude.ai, on the **Advanced** tab of Claude Tag's **Slack** page.